**Q: Conversion elements in the litigation-legal claim-chart templates?**

There are three, based on Restatement (Second) of Torts § 222A. The claim-chart skill in Anthropic's litigation-legal plugin lists them as follows:

1. Plaintiff's ownership or right to possession of the property at the time of conversion
2. Defendant's wrongful act (exercise of dominion inconsistent with plaintiff's rights)
3. Damages

The first element is met by either ownership or a right to possession, and it is measured at the time of conversion. This is a baseline list, not controlling law. Confirm whether your jurisdiction's pattern jury instruction or statute adds, drops, or rewords any element, and edit the list before mapping if it does.